Learning the deal team's tools, a tax associate asks how a required stockholder vote would be recorded, including the level of support needed and the law behind it. The closing-checklist skill in the corporate-legal plugin of Anthropic's claude-for-legal repository answers through the corporate action fields of its handoff schema, the format that carries pre-closing actions from upstream skills to the checklist:

```yaml
  # Corporate action fields
  approval_body: "[Shareholders | Board | Committee | Regulator]"
  approval_threshold: "[e.g., 75% disinterested stockholder vote for §280G cleansing]"
  statutory_or_charter_source: "[e.g., IRC §280G(b)(5)(B); Charter Art. IV §2]"
```

The example threshold is a 75% disinterested stockholder vote for §280G cleansing, and IRC §280G(b)(5)(B) is the example statutory source. These values are illustrations inside a template, marked "e.g.", showing the associate where the threshold and its statutory or charter basis belong for any approval.